Two colleagues at a veterinary-clinic software company want to run an appointment-reminder agent on servers that they operate themselves. One of them is new to Anthropic's tooling and has no idea where to begin. The other already belongs to the parent company's Claude Console organization.

What fits their plan is self-hosted Claude Managed Agents, and access to it is granted on request. The newcomer's route is to contact the company's Anthropic account team and ask for access.

The second colleague may need no request at all. If the parent company's Claude Console organization already has access, she signs in to the Claude Console at https://platform.claude.com and switches to that organization. After switching, she reloads the self-hosted Claude Managed Agents page that she was viewing.